A developer at a campground booking site wants to show weather warnings as cards, one per warning. He has the Ruby weather server from the Model Context Protocol (MCP) tutorial running and is about to split the tool's text on line breaks to find the pieces.

He can skip the parsing, because `get_alerts` also returns JSON that matches its output schema, the declared shape of its result. That schema, written with the Ruby MCP SDK's `output_schema`, has one required property, `alerts`. It is an array described as "Active alerts, empty if there are none". Each item is an object with five string fields, all required:

- `event`: the kind of weather event
- `area`: the area the alert covers
- `severity`: how severe the event is
- `description`: what is happening
- `instructions`: what people in the area should do

His card code loops over `alerts` and handles the empty array. It checks for error results separately, since those are exempt from the schema.